Work that repeats, such as a recurring report, can run automatically at an interval the user picks, or be started whenever it is wanted; in Claude Cowork this is handled by scheduled tasks. A different need arises when several tasks belong together and should draw on the same files, context, and memory. For that, Claude Cowork on paid Claude plans offers projects, which gather related tasks into a single workspace.